**Which roles need AI capability when a life sciences pilot scales**

Every role, from the C-suite to bench scientists, needs deep AI capability if a successful pilot is to scale. For that reason, pilots should serve as the starting point, or launchpad, for upskilling staff in AI. This is Anthropic's recommendation, made in the "Scale impact" step of its Enterprise AI Transformation Guide for Life Sciences.